**Appending a reminder to the results breaks the rule**

Some Go applications tack a line such as "keep the answer short" onto every user turn sent to Claude. That habit has to be switched off for one turn: the reply to a pending `ToolUseBlock` from a tool with `AllowedCallers` set. Under programmatic tool calling on the Claude API, mixing text or other block types into that user message isn't allowed, because it may hold `tool_result` blocks only.